Every Friday a marketing coordinator at a software company copies campaign results from one ad platform after another into a single document for her director. She wants one report that spans all of the accounts.

The Windsor.ai for Paid Media plugin for Claude has a command for this:

```
/campaign-report
```

It produces a campaign performance report across every connected ad account. The platforms it covers are Google Ads, Meta Ads, TikTok Ads, LinkedIn Ads, Microsoft Ads, Amazon Ads and ChatGPT Ads. The report's scope is the set of connected accounts, so the accounts that she wants included need to be connected. The plugin is made by Windsor.ai and is listed in the Claude marketplace.